The reference custom tool loop, a TypeScript client for Claude Managed Agents (beta), doesn't require that it sent an approval itself. Another client connected to the session can approve a call, and so can an earlier run of the same process, because the loop honors whichever `user.tool_confirmation` event is processed first for that call. The same opening serves a script that can use an API key, a Claude API access token or a self-hosted worker's cloud credentials: it can approve itself. Keep those credentials away from scripts.